Transcripts, summaries, next steps, and playback links are resources tied to an individual Zoom meeting recording. A Claude user who needs the written record of a recorded meeting, a summary of it, the next steps from it, or a link to play it back can reach them through a connector on the Claude marketplace. That connector is Zoom for Claude, whose listing groups these four items as "recording-specific resources."